**Why an approval in Claude Managed Agents does not pause the agent**

Claude Managed Agents is in beta and uses the beta header `managed-agents-2026-04-01`. One of its features, async tools, has the agent call its tools from scripts. A consequence is that the agent carries on with its work while one of those calls waits for a response from you. Consider an agent that asks a person to sign off on a refund. Unless some other mechanism blocks the refund, the payment can be sent while the question is still unanswered.

Permission policies, the rules that decide whether a tool call needs your confirmation, are evaluated for every individual call that a script makes. When a call needs confirmation, it stays unstarted until you allow it. The wait extends no further than the code that depends on that call's result.

The unit that an approval holds is therefore a single call. The agent remains free to act, its other scripts can keep running, and even the script that issued the waiting call can proceed with its remaining calls. The server can delay a call, but the pending approval is no session-wide stop. Custom tools put the job on your side: your client holds the call until you decide to allow it.

Two effects follow for the period in which a call waits. First, order is not guaranteed. If call A is waiting and you allow a later call B, then B can begin while A is still pending. Second, the agent may find a different route to whatever the waiting call was meant to accomplish, and it can take that route before you have answered.